Natural language is the way users handle workforce tasks once Claude is connected to a Deel account, Deel's Claude marketplace listing says. A user can ask in ordinary words to run a payroll calculation, handle time-off, track a payment, manage a contract or query data in the HRIS, the human resources information system. The plugin that provides these abilities is listed under the name Deel.